# Critique of a status report on dropped thinking

An engineer posts this update about an agent built on the Claude API, whose replayed `thinking` blocks must pass the prefix check (the test that the earlier conversation is unchanged):

> Merged one PR fixing two history edits. Diagnosis headers are down. Entries per request average 0 on first requests and climb steadily in long chats, so long chats need work.

Each claim has a flaw.

**"One PR fixing two history edits."** Any improvement now has two possible explanations, and neither change can be reverted alone. Split the work: one cause per diff, with a new measurement after each.

**"Diagnosis headers are down."** That header is unpublished and best-effort, so fewer headers may only mean fewer arrived. A drop without a header still counts. The reliable record is the `input_transformations` field in the response body, returned with the `thinking-binding-controls-2026-08-01` beta.

**"0 on first requests."** A conversation's first request replays no thinking, so it cannot fail. The same blind spot covers short turns that produced no thinking block and harnesses that strip thinking. The report needs the replayed-thinking count ahead of the drop count.

**"Climb steadily in long chats."** Once a block is stale, it fails again on each later request. A block invalidated at request 3 of a 30-request conversation keeps producing entries through request 30, all from one break. The per-request figure can only rise with conversation length.

A usable report states, in order: blocks replayed, conversations with a first break, the turn at which each break occurred, and the single diff under test.